**What green, yellow and red cells mean in the month-end workbook**

Three fill colors cover five possible outcomes when Anthropic's small-business plugin compares ledger deposits against payment processor settlements. A red cell holds either `MISSING_IN_LEDGER` or `UNMATCHED_DEPOSIT`. Yellow goes to `DATE_MISMATCH` and to `UNRECONCILED_IN_LEDGER`. Green is reserved for a single value, `RECONCILED`. The color coding is applied to the Status column of the Reconciliation sheet in the month-end-prep skill's close packet.